**Model fallback leaves no event**

Model fallback in self-hosted Claude Managed Agents, where another Claude model answers a request that a safety classifier declined on the `anthropic` provider, is not reported by any event. Watching events therefore won't tell you that it happened. The evidence is on the session: retrieve it, and if the fallback model wrote the latest reply, the session shows that model's ID where the agent's own model ID would normally appear.